**Checking the shape of a mouse call before storing it**

A data engineer at a museum keeps a log of every pointer action requested while Claude works in the collection catalogue. Some rows fail to load, and he needs to know what a well-formed record contains.

Each mouse tool call in the `computer` toolset of the Claude Messages API is a tool use block with six fields. `ComputerMouseMoveToolUseBlock` is a typical case:

- `type` is `"tool_use"`, and its default is `tool_use`.
- `id` is a string matching `^[a-zA-Z0-9_-]+$`, so it holds only letters, digits, underscores and hyphens.
- `caller` tells which party invoked the call.
- `input` is an object specific to the tool, here `ComputerMouseMoveInput`.
- `name` is the tool's name, here `"mouse_move"`.
- `toolset_name` is `"computer"`.

Across the mouse blocks, the fixed `name` value and the `input` type are what differ. His validator can share one check for the other fields and choose the `input` check by `name`.